Async tools on the Messages API let an application answer a slow tool call at once with a `"running"` result and send the outcome later. The feature needs a supporting model, meaning Claude Opus 4.8 or newer. The supported model IDs are `claude-fable-5-2`, `claude-mythos-5-2`, `claude-fable-5-1`, `claude-mythos-5-1`, `claude-fable-5`, `claude-mythos-5`, `claude-opus-5-6`, `claude-opus-5-5`, `claude-opus-5`, `claude-opus-4-8`, `claude-sonnet-5-6`, `claude-sonnet-5-5`, `claude-sonnet-5` and `claude-haiku-5-5`.